**Q: Want my Zoom chat messages to show up as sent by a real person, not a bot. Which API, which auth?**

Use the Zoom Team Chat API, which the Zoom plugin's `build-zoom-team-chat-app` skill calls the user type of integration. Messages sent through it appear as coming from the real authenticated user. It requires User OAuth with the `authorization_code` flow, and its endpoints belong to the `/v2/chat/users/...` family. The other integration type, the Chatbot API, is the wrong fit for this goal, because it sends messages under a bot's identity and relies on a different grant, `client_credentials`.